**I clicked Deploy two hours ago and half my users still have no Claude in Word. Did the Claude for Government rollout fail?**

Two hours is too soon to conclude that. A deployment of the Claude for Microsoft 365 add-in (in early access in Claude for Government) from the Microsoft 365 admin center can take up to 24 hours to reach every assigned user. Users may also need to restart the Office application before the add-in appears, so ask them to close Word and open it again. When the deployment has reached someone, that person sees a **Claude** button on the **Home** tab of the ribbon in Excel, Word, and PowerPoint.